Suppose you added a plugin in claude.ai and want its skills in Claude Code. Begin a Claude Code session using the account that holds the plugin, and it arrives as a synced plugin. It still has to be loaded, so either restart Claude Code or type `/reload-plugins` inside the session. To get a plugin onto your claude.ai account, add it from the plugins page, because command-line installs in Claude Code never get recorded there.